**New skill on disk, Claude Code session already running**

*Question:* I just wrote a skill and edited another one while my Claude Code session was open. I'd rather not restart and lose my flow. Any way to make them available now?

*Answer:* Run `/reload-skills`. It re-scans the skill and command directories, so skills that were added or changed on disk during the session become available with no restart.

```
/reload-skills
```

Afterward the command reports how many skills are available, along with how many were added or removed. Use those numbers to check that your new skill was picked up. Pending plugin changes have a separate command, `/reload-plugins`.